A loader at a public-library chatbot project crashes on its first run: it expected a bare list of records and a workspace value in each one.

A raw response from `GET /v1/organizations/analytics/usage`, part of the beta Usage and Cost Analytics API, is an object with four top-level fields. `data` holds the rows, `has_more` is a boolean, `next_page` is a token, and `data_refreshed_at` is a timestamp. Abridged, for a query grouped by model:

```json
{
  "data": [
    {
      "starting_at": "2026-09-03T00:00:00Z",
      "ending_at": "2026-09-04T00:00:00Z",
      "group": {"model": "claude-sonnet-5", "workspace_id": null, "api_key_id": null, "actor": null},
      "usage": {"total_tokens": 5590800, "requests": 4210}
    }
  ],
  "has_more": true,
  "next_page": "page_V2mQ4dkt9HcbX3pLr...",
  "data_refreshed_at": "2026-09-18T16:02:11Z"
}
```

The loader reads rows from `data`; each carries `starting_at`, `ending_at`, `group` and `usage`. Dimensions in `group` that weren't grouped are `null`, so `workspace_id`, `api_key_id` and `actor` must accept null here.